**Code review flagged that my `docx` skill entry has a `version` key. The reviewer says Anthropic's own skills don't take one. Who's right?**

Your entry is valid. In the `skills` array of a Claude Managed Agents agent, `version` is accepted on both kinds of reference: pre-built skills with `type: "anthropic"` and custom skills with `type: "custom"`. It takes either `"latest"` or a specific version number. The field is also optional on both kinds and defaults to `"latest"`, so these two entries mean the same thing:

```json
[
  { "type": "anthropic", "skill_id": "docx" },
  { "type": "anthropic", "skill_id": "docx", "version": "latest" }
]
```

Use a specific version number when you want one particular version of the skill. Agent creation, where this array is passed, uses the `managed-agents-2026-04-01` beta.